**Do I need to write my own signature check for incoming Claude Managed Agents webhooks in a Java service?**

You don't. The Anthropic Java SDK has a helper in its beta namespace, `client.beta().webhooks().unwrap(...)`, that handles verification. A single call checks the webhook's signature, checks its timestamp, and parses the payload into an event. When it can't do that, it throws `AnthropicWebhookException`.

```java
import com.anthropic.core.UnwrapWebhookParams;
import com.anthropic.core.http.Headers;

var webhookEvent = client.beta().webhooks().unwrap(UnwrapWebhookParams.builder()
    .body(rawBody)
    .headers(Headers.builder().putAll(requestHeaders).build())
    .build());
```

`rawBody` is the unmodified body of the incoming HTTP request, and `requestHeaders` is its headers as a `Map<String, List<String>>`. Your handler therefore has two outcomes to cover: a verified, parsed `webhookEvent`, or an `AnthropicWebhookException`.